**Q: I figured I'd have to wait until my Claude survey ends to see anything. When do results appear, and what do I get?**

There's no need to wait, because results aggregate while the survey is still live. Open the survey under Analytics > Surveys to see:

- The total number of responses and the response rate
- How responses divide between Cowork and chat
- Bar charts for multi-select questions
- A feed of written answers, each tagged with group, surface (Cowork or chat), and date

Filtering the feed by group lets you read one department's or team's answers by themselves. Surveys are in beta for Claude Enterprise plans and unavailable during the beta to organizations using customer-managed encryption keys (CMEK).